Does a pod on Google Kubernetes Engine (GKE) need its own style of Anthropic configuration to federate to the Claude API? Not when it uses Google-signed tokens. It fetches from the same URL as Cloud Run or Compute Engine, gets the same `email` claim, and presents the same issuer, `https://accounts.google.com`, so Workload Identity Federation (WIF) is configured identically. This holds once the Kubernetes service account is bound to a Google service account through GKE Workload Identity, at which point the token is served by the GKE metadata server.